**Why `sts:AssumeRole` alone is not enough for `role-to-assume`**

Two permissions are needed before a GitHub Actions workflow can assume an AWS role through the `role-to-assume` setting of `aws-actions/configure-aws-credentials@v4`. One is `sts:AssumeRole`, which the workflow's IAM user already had when the long-horizon coding agent demo was deployed from scratch. The missing one, which the demo's LEARNINGS.md (in `anthropics/riv2025-long-horizon-coding-agent-demo`) says was then added to the IAM user's policy, is `sts:TagSession`.